**An `input_required` status does not list the requests**

Seeing that an MCP (Model Context Protocol) Task is waiting tells the client nothing about what to supply. This `tasks/get` response from SEP-2322 (Multi Round-Trip Requests, 2026-02-03) has no `inputRequests` field:

```json
{
  "id": 2,
  "jsonrpc": "2.0",
  "result": {
    "taskId": "echo_dc792e24-01b5-4c0a-abcb-0559848ca3c5",
    "status": "input_required",
    "statusMessage": "Input Required to Proceed call tasks/result",
    "createdAt": "2026-01-27T03:38:07.7534643Z",
    "lastUpdatedAt": "2026-01-27T03:38:07.7534643Z",
    "ttl": 60000,
    "pollInterval": 100
  }
}
```

A second request with the same `taskId` is needed to discover the missing input, and its method is `tasks/result`. Because the SEP preserves only the accepted design, the current specification prevails if the protocol has moved on.